**HubSpot workflows, Salesloft AI email tasks and Salesforce campaigns from Common Room**

Adding contacts to a Salesforce campaign may set off automation that the customer has built. Queuing a Salesloft AI email task gives the owner a RoomieAI email to review and send from Salesloft. Entering a HubSpot workflow launches that workflow's automation, such as property updates, tasks and emails, which should be presented as automation rather than called an email send. The Common Room plugin's contact-actions skill routes all three through a single action, enroll_in_sequence.